**Q: What does plugin-dev's example Kubernetes skill treat as the default way to roll out an update, and what if my app can't have two versions running at once?**

The Kubernetes Operations skill in the plugin-dev plugin's advanced plugin example (`anthropics/claude-plugins-official`) calls the rolling update the default strategy. It is a gradual replacement, meant for standard deployments and minor updates:

```yaml
strategy:
  type: RollingUpdate
  rollingUpdate:
    maxSurge: 1
    maxUnavailable: 0
```

For stateful apps that can't run multiple versions, the skill recommends Recreate, which stops all pods and then creates new ones:

```yaml
strategy:
  type: Recreate
```